**Q: We already use `mcp-inspector --cli` in CI. Should we switch everything over to `mcpdo`, or do they serve different purposes?**

They serve different purposes, so your CI jobs can stay as they are. Both come in the `@modelcontextprotocol/inspector` package. `mcp-inspector --cli` connects, runs one `--method`, disconnects and remembers nothing between runs. That suits CI assertions, where each run yields one JSON blob.

The experimental `mcpdo` client connects once and keeps named connections in a background daemon. Choose it for exploring an MCP server, for agent tool use, and for multi-step flows that have to share one session, such as tasks, subscriptions and elicitation.